**Anonymous inner classes make me wince, and our codebase chains futures everywhere. Must I write an `AsyncStreamResponse.Handler` to catch pagination failures in the Anthropic Java SDK?**

You can skip the handler. On the asynchronous client, subscribe to the auto-pager with a plain lambda, call `onCompleteFuture()` on the result, and attach `whenComplete`:

```java
CompletableFuture<BatchListPageAsync> pageFuture = client.async().messages().batches().list();

pageFuture.thenAccept(page -> page.autoPager()
    .subscribe(batch -> {
        IO.println(batch);
    })
    .onCompleteFuture()
    .whenComplete((unused, error) -> {
        if (error != null) {
            throw new RuntimeException(error);
        } else {
            IO.println("No more batches");
        }
    }));
```

The failure check differs from the handler's. `AsyncStreamResponse.Handler` passes an `Optional<Throwable>`, while `whenComplete` passes a plain `error` that is non-null when pagination failed and null when the items ran out.